Hoisting, in Claude's OpenAI SDK compatibility layer, means collecting all `system` and `developer` messages from any position in the chat, joining them with a single `\n`, and supplying the string as the Claude API's top-level `system` field before every message. Most OpenAI SDK inputs map directly to Claude API parameters, and this handling is one distinct difference. For the Python message list below, the `system` field becomes `"Be brief.\nUse metric units."`.

```python
messages=[
    {"role": "system", "content": "Be brief."},
    {"role": "user", "content": "How tall is Mont Blanc?"},
    {"role": "developer", "content": "Use metric units."},
]
```